**The WorktreeCreate hook on our SSH boxes is sandboxed like everything else in Claude Desktop, right? So we can roll out the update without looking at it?**

No. In a Claude Desktop SSH remote session, the host's `WorktreeCreate` hook runs as the SSH user and outside the sandbox. Claude Desktop 18.57950.1 or later runs it by default on a Linux host when a user starts a remote session with **Worktree** turned on, and the session works in the folder that the hook makes.

Because the sandbox doesn't contain it, review the hooks on your hosts first, before your users' devices update to a version that runs the hook.